**37 partner connectors, or an uploaded file**

Thirty-seven partner connectors are available for bringing a business's existing tools to Claude, among them Zapier, Slack, Microsoft 365, Google Workspace, Docusign, Canva, Xero, Stripe, Square, Gusto, Salesforce, Shopify, HubSpot, PayPal, and Intuit QuickBooks. When an owner has connected nothing, an uploaded statement or spreadsheet is enough for most workflows to run. The plugin that works this way is Claude for Small Business, listed in the Claude marketplace.